A quality manager wants to trace a batch of parts, but this run had only live system links and none of the shop-floor files. Would a blank inspection sheet make her director think that no inspections took place?

The data-consolidate skill in the Claude for Manufacturing plugin guards against that reading. In a connector-only run, five tabs of the consolidated workbook cannot be built: production output, downtime, inspection, plan and lots. Lots are on the list because lot numbers come only from the MES (the shop-floor production system) or quality exports.

The skill tells Claude to name each of these tabs as missing and not to leave them empty. An absent tab is a named gap, while an empty tab reads as "nothing happened." The manager sees that lots and inspection are missing from this run, and that lot numbers need an MES or quality export.